**My agent can't spawn any more subagents, yet the earlier ones are all sitting idle. I thought only busy ones counted. What's happening on self-hosted Claude Managed Agents?**

Idle threads count too. `limits.max_live_subagent_threads` (`CMA_LIMITS__MAX_LIVE_SUBAGENT_THREADS`) is the most subagent threads a session can hold at one time, and a thread keeps its place until it is archived or terminated. When the session reaches the limit, the agent can't start a new subagent.

The default is `25`, and you can set any value from `1` to `4000`. Room opens up as threads are archived or terminated, or you can raise the setting. Agents that belong to dynamic workflow runs are not counted here. `workflows.max_live_threads` limits those across a session's runs.